**Briefing: who sees what in Claude Meetings**

Claude Meetings is Anthropic's beta product, announced November 12, 2026, for adding Claude to video calls. Content from a meeting appears in two places, with a third announced as coming, and each has a different audience.

**The call's chat.** Team members can put questions to Claude aloud or by typing, and its default is to answer in writing. An answer that Claude posts in the chat can be read by everyone on the call. When outside guests are present, Claude posts its notice in the chat and does not reply there.

**The meeting's page in claude.ai.** Claude creates a separate page for every meeting, containing the notes, the transcript and whatever it built. Viewing the page and editing Claude's work are open to people from the organization who are on the invite. Others in the organization can be given access by sharing from the page. The remarks of outside guests are part of this record, since they are included in the notes and transcript.

**Partner tools.** In the announcement, Anthropic said users would soon be able to send a meeting's transcript to the tools their team already uses. It named Gong, Attention, Granola, Fireflies.ai, Otter and Plaud as examples of the partners it was working with on this.